**Two teammates disagree: one says Claude Managed Agents reaches GitHub through a mount, the other says through MCP. Who's right?**

Both are, because the Managed Agents beta provides two separate pieces. The mount is a session resource of type `github_repository`, which places a copy of the repository inside the session sandbox where the agent works. The other piece is GitHub's MCP server, which the agent connects to when it needs to make pull requests. An agent that should work on the code and then propose a change uses the two together. The mount also has a speed benefit over time: GitHub repositories are cached, so a later session that uses the same repository starts faster.